**Q: We share a few Slack channels with outside vendors. Will Claude start answering people in those once it's installed?**

Not on its own. A channel that your workspace shares with another company is a Slack Connect channel, and Claude Tag, the Claude app that works in Slack, treats those separately. It replies in a Slack Connect channel only where an Owner or a Claude Tag admin of your Claude organization has turned it on. Even after one of them turns it on, Claude works there with limited access. Until an Owner or Claude Tag admin makes that decision for a shared vendor channel, Claude doesn't reply in it.